**Picking the site where you create an Admin API key**

A reporting script that must reach every organization under a parent needs a broader key than a script serving just one. Since December 8, 2026, new Admin API keys made in claude.ai or the Claude Console have covered a single organization, while keys that predated the change kept their access. The broader key came from admin.claude.com, once the parent organization was enrolled and included a Claude Enterprise organization. The program to enroll in is Centralized Management, which exited beta that day.